Embedding a Zoom meeting in an iOS app involves several separate topics. The meeting can use the default UI or a custom one, authentication combines PKCE with SDK auth, a host starts a meeting with a ZAK, and the app needs mobile lifecycle handling. In the partner-built Zoom plugin for Claude, found in the anthropics/knowledge-work-plugins repository, these topics of the Zoom Meeting SDK for native iOS apps are grouped under one skill, `zoom-meeting-sdk-ios`.